An organization can stop Claude Code from picking up customizations that come from user and project sources. Four kinds are covered: skills, agents, hooks and MCP servers. The administrator either lists the specific kinds in an array or uses `true` to shut out every one of them. The managed settings key that takes this value is `strictPluginOnlyCustomization`, which Claude Code honors only from a managed source.